**Server-directed task creation in MCP Tasks**

"Server-directed" describes who chooses to create a task in MCP Tasks, the Model Context Protocol extension for long-running operations. The server makes that choice separately for each request. The client opts in once through the extension capability, `io.modelcontextprotocol/tasks`, and then has to handle whichever result shape arrives: the final result, or a task handle to poll. MCP Tasks needs no per-tool warmup and no per-request flag asking for a task.